Last quarter's commands are still in the team wiki, and a platform engineer at a grocery-delivery app wants to reuse them, lightly edited, to connect a second Google Cloud project to Anthropic. It looks like a time saver.

The setup should come from Anthropic's Verification Portal instead, which shows it for the specific account being linked:

1. Open https://portal.anthropic.com/linked-accounts and click **Link account**.
2. Select the cloud and enter the account's ID, which for Google Cloud is the project ID.
3. Click **Next** to see the setup for that account.
4. Run it in the account that was entered, exactly as shown.

Verification checks for exactly that setup, which is why a hand-edited copy, or the right commands run in a different project, is the wrong approach. If a separate cloud admin has to run the setup, the engineer sends along the commands from the portal.